Switching to another model, adding a tool, or rewriting the system prompt partway through a conversation all need the same step on Claude API message threads (beta). A continue request won't accept such changes, since `system` and `tools` are create-only and `model` is fixed. Take your own copy of the whole conversation, apply the updated values, and open a new thread with a create request.